The fleet checklist for local Model Context Protocol (MCP) server security has five items for organizations:

1. An allowlist of approved servers with published acceptance criteria.
2. A continuous inventory of MCP client configurations on managed machines.
3. A documented default isolation posture for local servers.
4. Audit logs of MCP activity on managed machines.
5. The ability to block a specific server's egress (outbound network traffic) and rotate its credentials across the fleet.